Interleaved thinking, Claude's reasoning between tool calls, matters to a Claude Platform developer in three situations. The first is building an agent whose next step depends on what a tool returns. The second is seeing reasoning appear partway through a loop of tool calls. The third is setting output limits or estimating cost for a task with many tool calls, since each round of thinking is billed as output and then as input for the rest of the turn.